**`max_tokens` is a shared limit**

`max_tokens` has two consumers in a Claude Messages API request that uses thinking: the reasoning Claude does first and the answer it writes afterward. Thinking counts toward the limit, so the value must leave room for both. This Python request gives `claude-opus-5-6` a limit of 16000:

```python
import anthropic

client = anthropic.Anthropic()
response = client.messages.create(
    model="claude-opus-5-6",
    max_tokens=16000,
    thinking={"type": "adaptive"},
    messages=[{"role": "user", "content": "Compare two ways to paginate a large table."}],
)
```